**When I resume my custom subagent, can I drop its definition from the second call, since the session already ran it once?**

Keep it. When you resume a custom subagent in the Claude Agent SDK, pass the same agent definition in the `agents` parameter for both the first query and the resuming query. A simple way is to define it once and reuse it, as in this Python code, where `session_id` is the value captured from the first query:

```python
AGENTS = {
    "endpoint-finder": AgentDefinition(
        description="Locates and catalogs API endpoints in a codebase.",
        prompt="You find and document API endpoints. Report each endpoint's path, method, and handler.",
        tools=["Read", "Grep", "Glob"],
    )
}
# First query
ClaudeAgentOptions(allowed_tools=["Read", "Grep", "Glob", "Agent"], agents=AGENTS)
# Resuming query
ClaudeAgentOptions(allowed_tools=["Read", "Grep", "Glob", "Agent"], agents=AGENTS, resume=session_id)
```

The resuming query also needs the agent ID in its prompt.